**"Avoid duplication" in skill-creator**

"Avoid duplication" is a rule in the skill-creator skill of Anthropic's financial-services repository. It says information should live in either SKILL.md (a skill's required main file) or the files in `references/`, and not in both. References files are preferred for detailed information unless it is truly core to the skill. SKILL.md keeps only essential procedural instructions and workflow guidance. Detailed reference material, schemas and examples move to references files, where they remain discoverable without hogging the context window.